Fatima removed every direct VM and disk permission from her runners' cloud identity, then spotted that it could still impersonate other service accounts and edit role assignments. She manages a self-hosted Claude Code environment with the self-hosted Agent Proxy (public beta) for an energy analytics team.

Those leftover rights must be ruled out as well. No identity that sessions can use (the runners' identity, the proxy's cloud identity, or credentials in Claude Tag bundles or the secrets file) may run workloads as, assume, impersonate, or create credentials for the identities used by the proxy's VM or by the orchestrator that starts on-demand runners.

Granting is off limits too. These identities must be unable to give anyone those rights, or any role or permission, in the cloud projects, accounts, Kubernetes clusters, and secret managers that host the proxy, runners, or orchestrator or hold their secrets.